**The Claude Managed Agents session tool runner reconnects by itself, so my own stream-reading function can skip reconnect logic, right? I'm on Python 3.12.**

It can't. In the standard wiring, the runner stops when your function returns:

```python
async def main() -> None:
    client = AsyncAnthropic()
    runner = client.beta.sessions.events.tool_runner(session.id, tools=[run_tests], max_idle=None)
    async with asyncio.TaskGroup() as group:
        running = group.create_task(runner.until_done())
        await follow_session(client)
        running.cancel()
```

`follow_session` is the event loop you write with the async client, and `run_tests` is your `@beta_async_tool` function. `follow_session` sends the `user.message` and reads the session's events. If its stream fails or ends early and it returns, `running.cancel()` stops the runner in the middle of the turn. It must therefore reconnect until it reads the status that ends the turn. `asyncio.TaskGroup` needs Python 3.11 or later, so 3.12 is fine.